An engineer maintains two tools for a property-management firm: a tenant chatbot that calls the Messages API, and a maintenance-scheduling agent that runs on Managed Agents. Korean-speaking tenants are moving into a new building, and he has spent an hour hunting for a setting that switches on non-English input for each tool.

No such switch is needed. Claude's multilingual support is always on in the Messages API and always on in Managed Agents. It is also available on every Claude model, so the chatbot on Claude Haiku 5.5 and the agent on Claude Opus 5.6 both have it already, and changing models later does not remove it.

The work that remains is in the prompt. For production use he should state the target language explicitly, and the system prompt is the most reliable place for that instruction.